**Q: If a coding agent at Anthropic reads a prompt injection, what stops it from sending data out?**

Tight egress controls limit where it can go. Anthropic Deputy CISO Jason Clinton wrote on July 21, 2026 that the company contains the blast radius at the coding stage by setting hard boundaries around identity and having developers code on remote virtual machines (VMs). He called the move relatively painless and said it gave more control and visibility than laptops alone. Agent traffic on these VMs is egress-allowlisted. This matters especially when the agent reads untrusted input, which can carry a prompt-injection payload. An injected instruction can't reach arbitrary destinations on the internet, and exfiltration paths are limited to a small set of monitored services.